A student working on a capstone project wants to arrange participants' video in her own layout inside a Windows app. Her listener class for the video area keeps failing to build, and she needs the full list of what it must contain.

In Zoom Windows Meeting SDK v6.7.2.26830, the Custom UI interface `ICustomizedVideoContainerEvent` requires 6 methods, according to the partner-built Zoom plugin's Virtual Method Implementation Guide (anthropics/knowledge-work-plugins):

```cpp
class VideoContainerEventListener : public ICustomizedVideoContainerEvent {
public:
    void onRenderUserChanged(IVideoRenderElement* pElement, unsigned int userid) override;
    void onRenderDataTypeChanged(IVideoRenderElement* pElement, VideoRenderDataType dataType) override;
    void onLayoutNotification(RECT wnd_client_rect) override;
    void onVideoRenderElementDestroyed(IVideoRenderElement* pElement) override;
    void onWindowMsgNotification(UINT uMsg, WPARAM wParam, LPARAM lParam) override;
    void onSubscribeUserFail(ZoomSDKVideoSubscribeFailReason fail_reason, IVideoRenderElement* pElement) override;
};
```

In order, they report a changed user for a video render element, a changed data type (video, avatar or screen name), a resized container, a destroyed element, window messages from the SDK's child HWND, and a failed video subscription. Omitting any one causes an abstract class error.